The sector seed reference (`sector-seeds.md`) of the S&P Global funding-digest skill describes its seeds, the starter companies listed for each sector, as starting points only. Claude is told always to expand a list with `get_competitors_from_identifiers` and to validate it with `get_info_from_identifiers`. According to the file, every seed has been validated against S&P Global's identifier system. If one nonetheless fails to resolve, the alias given in parentheses beside it should be tried before the company is dropped.